**Recommending a Claude Code plugin from a shell-based CLI**

When a CLI is a shell script and its plugin is listed in an official marketplace, three lines are enough to get Claude Code to suggest that plugin. The script tests `$CLAUDECODE` with `-n` and prints one line to standard error:

```shell
if [ -n "$CLAUDECODE" ]; then
  printf '%s\n' '<claude-code-hint v="1" type="plugin" value="example-cli@claude-plugins-official" />' >&2
fi
```

`example-cli` stands in for the name under which the official marketplace lists the plugin. The single-quoted line being printed is the `<claude-code-hint />` tag.